**Email reply: should the chart-description job stay on Claude Fable 5?**

Hi Tomasz,

You asked for three things before Thursday's call about the job that sends chart images to `claude-fable-5` on the Claude API and gets text descriptions back. Here is what I found and where to check it.

*Cost.* Claude Fable 5 charges $10 per million input tokens and $50 per million output tokens, against $8 and $40 for Claude Fable 5.2. Batch API requests are 50% off on input and output. Prompt caching has its own rates. On Claude Fable 5 a 5-minute cache write is $12.50 per million tokens, a 1-hour write is $20, and a cache read is $1. Please don't copy that read price to other models, since it differs by model: reads cost 10% of the base input price on Claude Fable 5 and 2.5% on Claude Fable 5.2. The full price list, with batch discounts and caching rates, is the Pricing page at https://platform.claude.com/docs/en/about-claude/pricing.

*Time left.* Claude Fable 5 is a legacy model with the status "Active (legacy)", and it won't be retired sooner than June 9, 2027. The place to look up its status, or that of any other Claude model, is "Model deprecations". That page, https://platform.claude.com/docs/en/about-claude/model-deprecations, also holds the retirement commitments for all Claude models.

*Safety background.* You were curious how the model was tested. The safety evaluations and the deployment decisions are in the system card, which covers Claude Fable 5 together with Claude Mythos 5: https://www.anthropic.com/claude-fable-5-mythos-5-system-card.

My suggestion is to spend the call on the migration guide to Claude Fable 5.2, because that is the current Fable model and its base prices are lower.

Best,
Ines